my-company-context.md, a reference file of the Common Room plugin in Anthropic's knowledge-work-plugins repository, explains how context about the user's own company is applied in account research and call prep. In the reasoning step of account research, findings are positioned relative to the user's ideal customer profile (ICP), with phrasing like "This account fits your ICP because...". For call prep, talking points are framed around the value of the user's product rather than generic advice.